The Claude Console's self-serve HIPAA flow has an eligible Claude API organization download two documents, the Business Associate Agreement (BAA) and the HIPAA Implementation Guide, and then accept the agreement. A step opens only after the document before it has been downloaded. Acceptance must come from an authorized legal representative of the organization. The enablement that results is bound to the exact BAA version that was downloaded, and it is permanent: an administrator can't disable it.